**In Anthropic's playground skill, does the example prompt code really skip settings left at their defaults and describe some values in words?**

Yes, on both counts. In the playground skill of the claude-plugins-official repository, `updatePrompt()` builds a `parts` array, adds a value only when it differs from `DEFAULTS`, uses qualitative language alongside numbers, and joins the parts into a sentence:

```javascript
function updatePrompt() {
  const parts = [];

  // Only mention non-default values
  if (state.borderRadius !== DEFAULTS.borderRadius) {
    parts.push(`border-radius of ${state.borderRadius}px`);
  }

  // Use qualitative language alongside numbers
  if (state.shadowBlur > 16) parts.push('a pronounced shadow');
  else if (state.shadowBlur > 0) parts.push('a subtle shadow');

  prompt.textContent = `Update the card to use ${parts.join(', ')}.`;
}
```

A `shadowBlur` above 16 becomes "a pronounced shadow", and a smaller value above 0 becomes "a subtle shadow".